**How do I tell programmatically why a resume was rejected? Everything looks like a generic 400.**

Read `error.details.error_code`. When the Claude API can't resume a turn under the Resumable Messages beta (header `resumption-2026-10-08`), it responds with a 400 `invalid_request_error` and puts a `resumption_` code in that field. It doesn't start the turn over for you, so your code decides what happens next.

The 400 codes are:

- `resumption_request_changed`
- `resumption_token_invalid`
- `resumption_token_unusable`
- `resumption_token_required`

Each has its own cause and fix. If you use message threads, add a branch for codes that begin with `thread_`. A request on a thread can return one, and those codes have separate fixes.